review-contract, a skill in Anthropic's Legal Productivity Plugin (repository anthropics/knowledge-work-plugins), lists three situations in which it should be used. The first is reviewing vendor or customer agreements. The second is when a clause-by-clause analysis against standard positions is needed. The third is preparing a negotiation strategy that includes prioritized redlines, meaning proposed edits to the contract, along with fallback positions.